Connectors, which Claude uses to pull data from other systems, follow a permissions rule described in Anthropic's guide "The AI investment firm." When a connector is one that each person signs in to, it uses that person's existing permissions. Through such a connector, Claude reaches only the documents that the signed-in person has access to. The guide states this while discussing research in an investment team's archives.